A farm-equipment vendor's sensor API rejects any request that isn't signed with a shared secret. Rafael, who is writing a Claude Code plugin for an orchard cooperative, needs to attach a timestamp and a signature alongside his key.

For APIs that require request signing, the MCP authentication reference in the plugin-dev toolkit (anthropics/claude-plugins-official), a guide to authenticating Model Context Protocol servers, gives an example script for HMAC signatures:

```bash
#!/bin/bash
# generate-hmac.sh

TIMESTAMP=$(date -Iseconds)
SIGNATURE=$(echo -n "$TIMESTAMP" | openssl dgst -sha256 -hmac "$SECRET_KEY" | cut -d' ' -f2)

cat <<EOF
{
  "X-Timestamp": "$TIMESTAMP",
  "X-Signature": "$SIGNATURE",
  "X-API-Key": "$API_KEY"
}
EOF
```

The script records the current time, signs it with SHA-256 HMAC using `SECRET_KEY`, and outputs three JSON headers: `X-Timestamp`, `X-Signature` and `X-API-Key`.